The "Do" list under Quality Standards in the contributing guide of the partner-built Zoom plugin, part of anthropics/knowledge-work-plugins on GitHub, ends with two upkeep items. Contributors are asked to check that moved or renamed docs still have inbound links, meaning links from other files that point to them. They are also asked to remove outdated guidance that no longer matches the current plugin structure.